Claude Models on Google Cloud comes in an Anthropic managed and a Google managed form, and both have identical extended thinking support through the Messages API. Extended thinking is the legacy feature in which a request sets a reasoning token budget with `budget_tokens`. In either form its status is available for Claude Opus 4.5 and Claude Haiku 4.5 and deprecated for Claude Opus 4.6 and Claude Sonnet 4.6. Adaptive thinking is recommended for any model that accepts both settings.